A secondhand clothing marketplace sends Claude photos of each listed item, defines a tool for recording category and color, and caches a long block of style rules. The backlog is large and not urgent. The developer would like the half-price background route, but suspects that it only accepts plain text prompts and has started stripping the requests down.

Stripping them is unnecessary. The Message Batches API on Claude Platform supports most Messages API features, including vision (image input), tools and caching. Each entry in a batch has a `params` object holding Messages API parameters, so the photo requests can be placed there and submitted with `client.messages.batches.create` in the TypeScript SDK.

Support has a few exceptions to check first: a batch request can't set `stream`, `speed`, `fallbacks` or `max_tokens: 0`, and it can't use async tools.